Keeping a password out of Claude Duet's view during a sign-in depends on who enters it. The password manager does the filling itself, placing the login straight into the web page. This is the explanation given in the Claude marketplace listing for the 1Password connector, which states: "1Password fills your login directly into the page, so Claude Duet can't see your password."